`claude_chat_created` entries show what an item in the Compliance API Activity Feed looks like. `GET /v1/compliance/activities` places such items in the `data` array, beside the paging fields `has_more`, `first_id`, and `last_id`. This sample has a `user_actor` as its `actor`:

```json
{
  "id": "activity_01DeFgHjKmNpQrStUvWxYzAb",
  "created_at": "2026-04-10T08:09:10Z",
  "organization_id": "org_01Wv6QeBcDfGhJkLmNpQrSt8",
  "organization_uuid": "abcdef01-2345-6789-abcd-ef0123456789",
  "actor": {
    "type": "user_actor",
    "email_address": "user@example.com",
    "user_id": "user_01TuVwXyZaBcDeFgH2JkLmN4",
    "ip_address": "192.0.2.34",
    "user_agent": "Mozilla/5.0..."
  },
  "type": "claude_chat_created",
  "claude_chat_id": "claude_chat_01CdEfGhJkMnPqRsTuVwXyZa",
  "claude_project_id": "claude_proj_01KGp4eZNug9ri4kE35RSppq"
}
```